# Flash cards: linked cloud accounts in the Verification Portal

Cover the back of each card and answer aloud. All cards concern linking cloud accounts in Anthropic's Verification Portal for Claude Platform.

**Front:** Which non-Linked statuses belong to an account that is linked?
**Back:** **In progress** and **Taking longer than expected**.

**Front:** Which statuses show that linking hasn't happened yet?
**Back:** **Waiting for verification** and **Verification failed**.

**Front:** A refresh of a linked account reports “Couldn’t verify access”. Name the possible causes.
**Back:** The access might never have been set up, might have been removed, or might have been set up in a way that the portal has stopped accepting.

**Front:** A Google Cloud command fails with “not in permitted organization”. What other wording has the same cause?
**Back:** “do not belong to a permitted customer”. Both point to a domain-restricted sharing policy.

**Front:** What does a domain-restricted sharing policy do?
**Back:** It limits IAM grants to members of your own Google Cloud organization.

**Front:** Who clears that block, and how?
**Back:** Your Google Cloud organization admins let the project grant a role to Anthropic's verifier service account, which the command names. You then run the command again.

**Front:** You're in the right organization and see “Admin access needed”. What decides your next step?
**Back:** Your role. If it can link accounts, click **Try again**. If it can't, ask someone whose role can.

**Front:** Why not change organizations after “You have view-only access here”?
**Back:** You can't move the link later. Since the page gives you no **Link account** button, ask an admin of all the organizations linked to yours in the portal, or contact Anthropic support.